Whenever a data engineer at an electric utility asks Claude Code for a new meter-reading import job, he retypes the same validation steps. He has started wondering whether some registration command would let him store them for good.

A custom Agent Skill handles this, and creating one for Claude Code means making a directory with a `SKILL.md` file inside. The file opens with YAML frontmatter whose required fields are `name` and `description`; the description says what the Skill does and when to use it. He saves this as `.claude/skills/meter-import/SKILL.md`:

```markdown
---
name: meter-import
description: Validates meter-reading imports. Use when writing or changing an import job.
---

# Meter Import

## Instructions
Check units first, then reject duplicate readings.
```

Claude discovers the directory and uses the Skill automatically, with no API upload. A personal version would go under `~/.claude/skills/` instead.